Substantive advice to a clinic client goes through `/status client` or a conversation in Claude for Law School Clinics, while appointment confirmations, brief updates and document requests are the job of `/client-letter [type]`. A summary of where a case stands, written for the client, for internal use or in court-ready form, comes from `/status [audience]`, which never files anything. To record in-person contacts, letters, emails and calls for one case in an append-only log that excludes substantive legal analysis, the Anthropic plugin provides `/client-comms-log [case]`.